**A conversation is parked today and reopened next week**

An application stops work on a Claude API conversation while an async tool call is running. It can record the call's ending in its stored `messages` and send nothing. Claude sees the ending whenever the conversation is next sent. Things differ if the chat stays active and just one call is dropped, because the ending then rides in the very next request. Where the last response has an unanswered server tool call or MCP connector call, the rules for requests with server tools apply. The block recorded in each case is the call's `failed` result.